**Configuring devices without an Anthropic account**

Some admins want Claude Desktop on a third-party provider (3P) to receive its configuration without contacting api.anthropic.com, and want users to sign in without an Anthropic account. One delivery method allows both, although other features may still rely on that host. Its cost is profile management: every edit requires shipping a revised profile, and each group with distinct settings gets its own. The method is MDM, and deployment speed should be agreed in advance when a different team operates it.